**Searching the codebase for a date that is not there**

Asked to move a meeting-minutes bot onto the `2026-10-21` revision of the Claude API, a developer searches the repository for a date string to change. The search finds nothing, and `package.json` shows a release of `@anthropic-ai/sdk` older than 1.0.0.

The dependency is the thing to change. Every request to the Claude API uses an API version. With the Anthropic TypeScript SDK, requests use the API version that was current when the SDK's major version was released. A project therefore moves to a new API version by upgrading to a new major version of the package, and a minor update does not do it.

Version 1.0.0 of the SDK is the first to use `2026-10-21`, so the bot's earlier release has to be upgraded across that major boundary. Anthropic's guide "Migrating to API version 2026-10-21" explains how to upgrade.